**Tool count of the Docusign plugin**

The Docusign plugin for Claude lists 24 tools on its Claude marketplace page. Going by their names, they cover users and accounts, envelopes, templates, recipients, reminders, agreements and workflows. The list opens with `getUserInfo` and closes with `getWorkflowInstancesList`, and it includes `createEnvelope`, `getTemplates`, `listRecipients`, `sendReminder` and `getAllAgreements` along the way.